A working Zoho Books connection does not give Claude the month's profit and loss figures, since no P&L endpoint exists on the connector. To fill that gap, the month-end-prep skill of Anthropic's Small Business plugin directs Claude to make a request ahead of Step 2 and to give the reason in a single line, namely that Zoho Books doesn't expose reports through the connector. The owner opens Reports → Profit and Loss → Export, chooses the target month, and provides the Profit and Loss export.